**How to keep a custom visual from a Claude conversation**

Custom visuals are the diagrams, charts and interactive visuals that Claude builds inline in its responses. The feature is in beta for all Claude users on web and desktop, in chat and Cowork. These visuals are ephemeral by default: Claude does not save them automatically, and they are not stored separately once the conversation moves on. A whiteboard sketch is a closer comparison than a finished file. Keeping one takes a deliberate step.

1. **Decide what the visual is for.** It might go into a slide, become a file, or keep developing over time.
2. **For notes, slides or a quick paste, choose Copy as image.** This captures a static snapshot of the visual.
3. **For a file, choose Download.** The visual is saved as an .svg or .html file.
4. **For ongoing work, choose Save as artifact.** The visual is converted into an artifact that you can keep, publish and iterate on over time.

The third option points to the main practical difference between the two features. An artifact is persistent and shareable from the start. A custom visual helps you think in the moment and lasts only if you choose to keep it. If you already know that you want something persistent, such as a tool, an app or a document to share, ask Claude to create an artifact instead of a custom visual.